**Inside `for message in runner:` with Claude's Python tool runner, am I supposed to call my function whenever a tool call shows up?**

You don't need to. The tool runner in the Anthropic Python SDK, created with the beta method `client.beta.messages.tool_runner(...)`, sends an API request on every iteration. If the response includes a call to one of the tools you supplied, the runner calls that tool and returns the result to the model in the next iteration. The loop body can simply print:

```python
# get_weather is a function decorated with @beta_tool
runner = client.beta.messages.tool_runner(
    max_tokens=1024,
    model="claude-opus-5-6",
    tools=[get_weather],
    messages=[{"role": "user", "content": "What is the weather in SF?"}],
)
for message in runner:
    print(message)
```